During tax season, an investor relations lead hears from one investor that a tax form never arrived. A quick search of the fund's documents looks complete, but she is no longer sure everyone got theirs.

The document-coverage-audit skill in the Juniper Square plugin for Claude answers this question. It checks, investor by investor, whether everyone in a Juniper Square fund received their K-1, 1042-S, NAV (net asset value) statement or account statement for a tax year or quarter. It also flags what a quick search misses, which is the gap she is worried about. She tells Claude the fund, the document type, such as the K-1, and the tax year. At quarter end, she can use document-coverage-audit the same way for NAV or account statements.